For a talk at a retirement village in Canberra, a volunteer named Margaret is preparing notes on staying safe online. She has been drafting them with Claude and wants to name an official Australian body whose job includes telling the public how to avoid trouble and where to turn for help.

That body is the eSafety Commissioner, the independent online safety regulator of the Australian Government. It raises public awareness in four areas: online safety issues, how to prevent risks, how to deal with harms, and the best pathways to support. These match what Margaret's audience wants to hear about. She can reach the eSafety Commissioner's website through the link in the Claude Help Center article "Report a Concern: Australian DIS Standard compliance".